**Hearing about another channel without watching it**

To be told in your own Slack conversation when something relevant appears in a different public channel or one of its threads, have Claude keep an eye on it. Claude needs membership there, stays silent in the watched channel, and reports where you asked. Guests in your conversation, or sharing it with another organization, cut off the incoming messages. The watch lasts until you tell Claude to stop or, if created from a thread, until that thread has been idle for 7 days. Claude Tag calls this following:

```
@Claude follow #incidents and tell me here if anything mentions billing
```